**Questions and answers about the Monte Carlo plugin for Claude**

*Where is it found, and how is it described?*
The plugin's page is claude.com/marketplace/plugins/monte-carlo, in the Claude marketplace. Beneath the name Monte Carlo is the description "Data & AI observability".

*How does a person add it?*
It can be added from that same page, through the link labeled "Add to Claude", which opens in a new tab.

*What does the plugin consist of?*
The page describes the Monte Carlo MCP server and lists its tools by name.

*Which tools deal with lineage?*
Two do. One is `getAssetLineage`, for the lineage of an asset. The other is `getDownstreamBiReports`, for downstream BI (business intelligence) reports.

*Which tools deal with use cases?*
There are three, and all share the prefix `getUseCase`: `getUseCases`, `getUseCaseTableSummary` and `getUseCaseTables`. The first name refers to the use cases themselves, the second to a table summary for a use case, and the third to a use case's tables.

*Does any tool relate to dashboards?*
Yes. `createCustomDashboardWidget` is on the list, and it is the only tool with "Dashboard" in its name. It should be kept apart from `getDownstreamBiReports`. The first is a `create` tool for a custom dashboard widget, and the second is a `get` tool for downstream BI reports.